**Q: Throwaway verification scripts from Claude Fable 5.1 keep landing in my repo as real test files. How do I separate checking its work from committing tests?**

Spell out the difference in your prompt. Anthropic's suggested wording lets Claude Fable 5.1 verify by any means while limiting what gets committed:

```text
Verify your work however you like; scratch scripts and quick checks need not be kept. Commit tests only where the task asks for them or this repository already keeps tests for this kind of change, sized like the neighboring test files — roughly one focused test per stated behavior — and don't turn scratch checks into additional permanent test files.
```

Tests qualify for a commit in two cases: the task requests them, or the repository already tests that kind of change. Their size should match nearby test files, about one focused test for each behavior the task states.